Gambit Robotics focuses on the kitchen by deliberate choice of its co-founders, Nicole Maffeo and Eliot Horowitz. According to Anthropic's case study on the company, they picked it because the kitchen cuts across demographics, cultures and income levels. That breadth gives it two qualities: it is a good environment in which to train models, and it presents a problem worth solving for nearly everyone.